Context size and output length cannot settle a choice among five Claude models, because all of them offer 1M tokens of context and 128K tokens of output on the synchronous Messages API. All five also let the model decide how much to think, the mode known as adaptive thinking. It is marked always on for Claude Sonnet 5.6, Claude Opus 5.6, Claude Fable 5.2 and Claude Mythos 5.1. The one model without the always-on marking is Claude Haiku 5.5.